Within the bucket policy for a customer-held Amazon S3 bucket under Anthropic's Enterprise Frontier Safeguards (EFS), `S3DeliversInventoryReports` lets the service principal `s3.amazonaws.com` call `s3:PutObject` under `inventory/*` and `safeguards-data/inventory/*`. The CloudFormation template limits the grant with these conditions, where `RetentionBucket` is the bucket resource:

```yaml
Condition:
  StringEquals:
    aws:SourceAccount:
      Ref: AWS::AccountId
    s3:x-amz-acl: bucket-owner-full-control
  ArnLike:
    aws:SourceArn: {"Fn::Sub": "${RetentionBucket.Arn}"}
```

The write is allowed only when it comes from the bucket's own AWS account, names the bucket itself as the source, and uses the `bucket-owner-full-control` ACL.